Retiring a hand-set thinking budget from a Claude API request can be done in two ways. On any model that supports adaptive thinking (Claude 4.6 and later, and Claude Mythos Preview), state the adaptive type explicitly as `{type: "adaptive"}` and remove `budget_tokens`. On models whose thinking is always on or on by default, such as Claude 5 and later models and Claude Mythos Preview, the field can simply be left out. Both edits touch one parameter, `thinking`, named `Thinking` in the C# and Go SDKs.